**`quickdesign meta` (Deploy Meta)**

`quickdesign meta …` is a command group in the QuickDesign CLI, the npm package `@quickdesign/cli`. QuickDesign calls the feature Deploy Meta. The commands wrap the `/api/deploy-meta/*` routes of the BFF, QuickDesign's server side. The group has two halves. The publish half turns designs into Meta ads, and the analytics half reports on the user's own Meta ad performance.

```bash
quickdesign meta publish-status <jobId> --watch --human   # publish half
quickdesign meta radar --account act_X --human            # analytics half
```